To confirm that entered text landed where it should on a PDF form without fillable fields, the filled file is rendered as page images and inspected. Claude is told to do this as the closing step, after the bounding boxes have been validated and the form has been filled. The command is `python scripts/convert_pdf_to_images.py <output.pdf> <verify_images/>`, applied to the filled PDF rather than the original. The pdf skill in anthropics/skills lists this check in FORMS.md under "Step 4: Verify Output".